**Dreams: models, statuses and billing**

Dreams, the Claude Managed Agents research preview that reorganizes a memory store into a new one, supports six models in the preview:

- `claude-opus-5`
- `claude-fable-5`
- `claude-opus-4-8`
- `claude-opus-4-7`
- `claude-sonnet-5`
- `claude-sonnet-4-6`

A dream job has one of five statuses: pending, running, completed, failed or canceled. Billing is at standard token rates, and the `usage` field reports the totals.